A freelance conversation designer named Priya is deciding whether an add-on for Claude covers enough of her working week. Her days involve building Voiceflow agents, fixing them, testing them and moving changes between versions, and she wants to see what the package holds first.

The Voiceflow plugin in the Claude plugin marketplace lists six skills, each aimed at a type of task:

- `voiceflow`
- `voiceflow-build`
- `voiceflow-debug`
- `voiceflow-environments`
- `voiceflow-evaluations`
- `voiceflow-functions`

Priya can match these to her work by name. Building agents falls to `voiceflow-build`, diagnosing broken behavior to `voiceflow-debug`, and saved tests to `voiceflow-evaluations`. Cloning environments and comparing changes belong to `voiceflow-environments`, while function code belongs to `voiceflow-functions`. The general `voiceflow` skill answers product questions and, according to the listing, routes tasks to focused skills.